# What a Claude Desktop crash report tells Anthropic

When Claude Desktop on third-party (3P) crashes or hits an error, the report that Anthropic can receive describes the failure and leaves out the conversation. It shows which app version and OS were running, what type of error occurred, and stack frames that have been redacted. What the user typed and what Claude answered are never included. These crash reports and error stack traces, together with performance timings, form the category called essential telemetry.